**What happens after saying yes to a plan**

Sam, a data analyst who maintains a reporting dashboard, has a proposal from Claude Code on screen for adding a new filter. It looks sensible, but he hesitates. He doesn't know whether he'll be consulted again or how he'll find out what changed.

The proposal came from Plan Mode, in which Claude researches first and returns a plan. Once Sam has reviewed the plan and accepted it, Claude works through it. Whether Claude checks in along the way depends on the permission mode, the setting for how much oversight he keeps; Manual mode, for instance, asks before each file edit or command. When the work is finished, Sam can see exactly what Claude did and how it reached its conclusions.